On native Windows, an uncommitted edit to a tracked credential or key file goes up unchanged when Claude Code's `claude --cloud` uploads your repository as a bundle, so stash that file first if the edit should stay local. macOS, Linux, and WSL hold back uncommitted changes to some such files (`.env`, `*.tfvars`, `id_rsa`, and `*.pem` are examples) and to files under a git filter like Git LFS. There the cloud session gets the committed version, or no file at all when nothing is committed, and Claude Code lists what it held back under `Left on this machine:`.